LaTeX output is what Claude's latest models produce by default for math expressions, equations and technical explanations. A prompt instruction switches this to plain text:

```text
Format your response in plain text only. Do not use LaTeX, MathJax, or any markup
notation such as \( \), $, or \frac{}{}. Write all math expressions using standard text
characters (e.g., "/" for division, "*" for multiplication, and "^" for exponents).
```